The pricing analyst tool at a furniture wholesaler gives shallow answers on tiered-discount questions. Its developer wants Claude to check its arithmetic before replying, but the company already operates with zero data retention, and she has held off on adding anything to the request until she knows it is covered.

Thinking is the fitting feature: Claude tests approaches and checks results before it writes the answer. Thinking is eligible for zero data retention, and the eligibility applies to `/v1/messages` requests that include `thinking`. One condition remains: restrictions apply to Covered Models, so she should check whether her chosen model is one of them and what those restrictions are.

In the Python SDK, the field is one argument to `client.messages.create`:

```python
thinking={"type": "adaptive"},
```

All thinking is billed as output tokens, whether or not its text is displayed.